**Editing `availableModels` and `deniedModels` to let Claude Code start**

`availableModels` and `deniedModels` are the managed settings to change when Claude Code exits at startup because the organization's policy blocks the default model and all of its fallbacks. An administrator can add a model that users can run to `availableModels`, or narrow the `deniedModels` entries that block every fallback. Users who don't administer the settings can't fix this themselves, because their own settings files can't widen either managed list. They should forward the message to their administrator.